Which recent Claude launches were ready to turn on, and what admin settings accompanied them? Anthropic planned to answer that in a live webinar, along with describing the changes in three areas: Claude apps, enterprise controls and the Claude Platform. The announced agenda also promised to show where setup guides for every topic covered could be found. These items were listed for "Claude Rearview Roadmap Review: October 2026".